# What Claude Desktop does when something fails: a comparison

Claude Desktop v18.19841.1 (2026-12-01) changed the response to four different failures. They differ in how much the app recovers by itself.

| Failure | Response after the release | Your part |
|---|---|---|
| An organization's SSH launcher that stays running exits with code 137 once Claude Code runs | It counted as a kill of Claude Code, and the app usually restarted Claude Code and continued the turn | Keep the launcher from using 137 for any other reason |
| A new local Code session's worktree folder can't be set up | A session that you start usually began in the project folder, with a notice, instead of stopping | Change the Worktree location in Settings if needed |
| Cowork's workspace stops unexpectedly | Claude's next command no longer restarted it, and commands failed until it started | Send a message in a new task |
| The "Couldn't connect to Claude" or crash screen appears | The screen took focus, as part of improved screen reader support | None listed |

The first two cases usually keep work moving, but the worktree fallback has a side effect. Once a session runs in the project folder, Claude edits your files directly on that folder's current branch, so read the notice before continuing. Cowork moved the opposite way and requires action from you.

The screen reader work included three other fixes. VoiceOver commands no longer opened Quick Entry. Quick Entry's controls on macOS, and its window on Windows and Linux, received names. Tab began returning to Claude after a screen reader reaches a blank area.